**Q: I assumed Claude Haiku 5.5 was a drop-in swap for Claude Haiku 4.5. We prefill the assistant turn, set a thinking budget and tweak temperature. Which of those break?**

All three can. Claude Haiku 5.5 returns a 400 for an assistant prefill (supplying the start of the reply yourself) and for `thinking: {type: "enabled", budget_tokens: N}`. It also returns a 400 for a non-default `temperature` or `top_p`, and for any `top_k`. On API version `2026-10-21` it is stricter still: any value of any of those three sampling parameters fails.

Your code worked earlier because Claude Haiku 4.5 accepts `budget_tokens` and prefill on every Claude API version. Its support for the sampling parameters is narrower, limited to API version `2023-06-01`.